**The `/keys` request and its JSON fields**

`/v1/compliance/transparency_log/keys` is the Compliance API path for the verifier keys of the Access Transparency transparency log (beta). With curl:

```bash
curl --fail-with-body -sS \
  "https://api.anthropic.com/v1/compliance/transparency_log/keys" \
  -H "x-api-key: $ANTHROPIC_COMPLIANCE_ACCESS_KEY" \
  -H "anthropic-version: 2026-10-21"
```

The top level of the JSON has three fields: `type`, always `transparency_log_keys`; `origin`; and `log_keys`. Every entry of `log_keys` holds `verifier_key` in the form `<origin>+<key_hash>+<base64 key>`, plus `key_hash`, `fingerprint`, `algorithm` and `public_key`, the last being base64 DER `SubjectPublicKeyInfo`.